**How the Zoom Video SDK Linux bot records that it has left the session**

The bot in the Zoom plugin's Linux Video SDK example keeps one flag to say whether it is still running: an `std::atomic<bool>` named `running_`, exposed through `isRunning()`. A GLib timeout callback in `main.cpp` reads it and quits the main loop once it is false. The callback that clears the flag when the session is left, after printing a log line, is `BotDelegate::onSessionLeave()`.

```cpp
bool isRunning() const { return running_; }
```

```cpp
void BotDelegate::onSessionLeave() {
    printf("[EVENT] Session left\n");
    running_ = false;
}
```